Having a key in `ANTHROPIC_FOUNDRY_API_KEY` is not enough for PHP code to reach Claude on Microsoft Foundry, because one of `baseUrl` or `resource` is also required. With the Anthropic PHP SDK, the `new` keyword is ruled out as well, as the class hides its constructor. Both points lead to the factory call `Foundry\Client::fromEnvironment`:

```php
use Anthropic\Foundry;

$client = Foundry\Client::fromEnvironment(baseUrl: 'https://<resource>.services.ai.azure.com/anthropic/v1');
```

The `<resource>` part of the URL is a placeholder to fill in.